A railway maintenance contractor's developer wants one small function that tells a cleanup job what to do when removing a claude.ai project doesn't return 200.

The job calls Delete project in the Compliance API (Claude Enterprise only, `delete:compliance_user_data` scope) on projects in the new projects experience. Three rules apply, checked in order, and the first match decides. This Python helper follows that order:

```python
def next_step(timed_out, status, headers):
    if headers.get("x-should-retry") == "false":
        return "do not repeat"
    if timed_out or 500 <= status <= 599:
        return "repeat with backoff"
    if status == 429:
        return "wait at least retry-after seconds, then repeat"
    return "no retry rule matches"
```

The header check comes first, so it overrides both later rules. A timeout or 5xx response comes second. A 429 comes last, and if it keeps recurring the job backs off, waiting longer between calls.